The Qlane connector in the Claude marketplace has several tools for reading test runs and their findings. They are `get_test_session`, `list_test_sessions`, `get_test_result`, `get_qa_baseline` and `list_defects`. The name `get_qa_baseline` refers to Qlane's QA baseline, which explores the app and writes its test cases.